**Has a failed recheck broken the connection?**

After a spring cleanup of cloud permissions, an engineer at a solar-installer marketplace rechecks an AWS account that was already connected to Anthropic. The recheck fails, and he worries that the connection is gone.

It isn't. When refreshing a linked account in the Verification Portal, where cloud accounts are linked, returns "Couldn't verify access", the account stays linked in the meantime. The message has three possible explanations: the access might have been removed, it might have been set up in a way that the portal no longer accepts, or it might never have been set up.

The fix is the same for all three, which is to grant the access again. He clicks **Link account** on the **Linked accounts** page, enters the same account, runs the setup shown, clicks **I've granted access**, and then clicks **Verify**.